# How Claude Approvals turns rules into one verdict

A Claude Approvals policy file, `.claude/approvals.yml`, is a list of rules. A rule's `verdict` says what Claude does and how many people (`seats`) have to approve a pull request. Three terms describe a rule's relation to a changed file.

A rule **matches** a file when its `paths` list includes the file and no `"!"` item removes it. It **applies** when it matches, its `mode` is `enforce`, and its `if` condition is either true or absent. It **covers** the file when it matches, its `mode` is `enforce`, and it has a `verdict`. Coverage doesn't depend on the outcome of `if`, with one exception: a condition that excludes the repository's visibility stops the rule from covering the file.

Approvals then works in four stages.

1. **Policy file.** Each changed file gets the nearest enforcing policy file that covers it and holds an applying rule with a `verdict` key.
2. **Rules.** The rules in play are those that apply to the file, either in that policy file or marked `nested: inherit` in a policy file higher up. When a `nested: bypass` rule with a `verdict` applies, it bypasses the `overwrite` rules in its own policy file and every rule in the policy files below it.
3. **Verdict per rule.** A rule contributes its own verdict, or its first `override` whose condition is true.
4. **Verdict for the pull request.** The strictest verdict across all changed files is the result.

Strictness has a fixed order: `blocks` ranks above `comments`, and `comments` ranks above `approves`. The `seats` requirement of every rule has to be satisfied, although the same person can count in more than one rule. Where rules set different `max_age` values, results expire at the shortest.